**My cost spreadsheet puts 325 tokens for the bash tool on every row, including Claude Opus 4.6. Is that correct?**

The Claude Opus 4.6 row is too high. For Claude 4.6 and earlier models, including the bash tool definition in a request adds 244 input tokens. The 325-token figure belongs to Claude 4.7 and later models and Claude Mythos Preview, so the older group pays 81 fewer tokens for the definition.

Give the spreadsheet another column for the tool use system prompt. It is a per-model amount that applies whenever a request contains any tool, and it is charged in addition to the 244 tokens. Command output, error messages and large file contents sent back to Claude are counted separately as well.